The instructions behind a wedding-speech helper were copied from a forum post about writing cover letters and then patched by hand. The developer can tell that the wording does not suit his product, yet he is unsure what a well-made prompt for toasts should look like.

The prompt generator in the Developer Console (console.anthropic.com) addresses that gap. Anthropic made the tool available there on May 10, 2024. It helps developers guide Claude to generate high-quality prompts tailored to their specific tasks. For this developer, the specific task is drafting wedding toasts, so he can use the prompt generator to get a prompt made for that job and drop the borrowed cover-letter text. Anthropic published a blog post about the tool at https://www.anthropic.com/news/prompt-generator.